# Troubleshooting: a Claude Code hook tried to stop something and nothing happened

Claude Code hook events differ in whether they can be controlled and in which signal they honor. Find your event below.

**The event has no decision control.** `Setup`, `Notification`, `SessionEnd`, `PostCompact`, `InstructionsLoaded`, `StopFailure`, `Interrupt`, `CwdChanged`, `DirectoryAdded`, and `FileChanged` exist for side effects such as cleanup and logging.

**The event only adds context.** `SessionStart`, `SubagentStart`, and `PostModelSwitch` can't block. They take `hookSpecificOutput.additionalContext`, and `SessionStart` additionally takes `initialUserMessage`, `watchPaths`, `sessionTitle`, and `reloadSkills`.

**You returned `continue: false` from `TaskCreated`.** Claude Code ignores it there. Exit with code 2 or return `decision: "block"` to cancel the task and send the message back to Claude.

**You returned `continue: false` from `TeammateIdle` or `TaskCompleted`.** That makes the teammate go idle, and on a `TaskUpdate` call Claude Code ignores it. To keep the teammate working or the task open, use exit code 2 or `decision: "block"`.

**You printed JSON from `WorktreeRemove`.** Its JSON output is discarded. A non-zero exit code fails the removal, provided the directory still exists afterward. `WorktreeCreate` works by path instead: a command hook prints the path on stdout, an HTTP hook returns `hookSpecificOutput.worktreePath`, and creation fails if the hook fails or the path is missing.

**You nested the decision on an event that reads it at the top level.** `UserPromptSubmit`, `UserPromptExpansion`, `PostToolUse`, `PostToolUseFailure`, `PostToolBatch`, `Stop`, `SubagentStop`, `ConfigChange`, and `PreCompact` expect top-level `decision: "block"` with a `reason`.